`delete` on `client.beta.organization.claude_tag.bundles.credentials` is the Anthropic Python SDK call that removes a Claude Tag Bundle credential. Pass the `apc_` credential ID first and the `capp_` Bundle ID as the `bundle_id` keyword. It works only for credentials that aren't read-only, it can't be undone, and it belongs to the Claude Tag API (beta, Claude Enterprise organizations only).

```python
import anthropic

client = anthropic.Anthropic()

deleted = client.beta.organization.claude_tag.bundles.credentials.delete(
    "apc_01SvpyRQK3nN6eH9uhRA7n1q",
    bundle_id="capp_011CZkZjLP1cWxj5EtMmdgbq",
)

print(deleted.bundle_credential_id)
```